A support operations lead, Fatima, owns about thirty prompts that her team sends to Claude, and she has one afternoon to tidy them. Some are a single sentence. Others combine a style guide, a customer's ticket history, three sample replies and a list of instructions. She wants to know where the effort pays off most.

The long, mixed prompts come first. XML tags, named markers such as `<ticket_history>` and `</ticket_history>` that enclose a block of text, are most useful when a prompt includes large amounts of context or data. They are particularly valuable in complex prompts that blend instructions, data, examples and other content types. Fatima starts by giving the style guide, the ticket history and the sample replies a tag pair each. Tags can still add clarity around smaller inserted content, so she handles those prompts afterward.